**Manual thinking budgets on Claude Mythos Preview and the 4.6 models**

*We route traffic to Claude Mythos Preview, Claude Opus 4.6 and Claude Sonnet 4.6, all with a fixed thinking budget. Is that allowed on all three?*

Yes, the Claude API accepts it on each of them. What you're using is extended thinking, in which you choose the budget yourself:

```text
thinking: {type: "enabled", budget_tokens: N}
```

On the two Claude 4.6 models it is deprecated, though the calls still go through. For all three, consider moving to adaptive thinking (`thinking: {type: "adaptive"}`), where Claude decides how much reasoning a request needs. Quality is the argument for it: adaptive thinking reliably performs better in Anthropic's evaluations. Claude 4.7 and later models are stricter and return a 400 error for `budget_tokens`.